To see how Claude actually handles the forms and links that a remote MCP server sends during a tool call, a developer needs to observe a real call. That matters for elicitation (requests for the person's input, MCP specification version 2026-07-28) because a declared `elicitation` capability doesn't promise that anyone sees the request. The way to get such a call is to add the server to Claude as a custom connector.